The entity-compliance skill, a filing-deadline tracker in Anthropic's corporate-legal plugin, does not claim authority over a registered agent's records. It says that for users of CT Corp, National Registered Agents or another registered agent service, the agent's compliance calendar is authoritative for their specific entities. The tracker's role, as the skill puts it, is "to organize and surface their data, not to replace it."